# Declared tokens and returned tokens in browser use

No special price sheet governs Claude's browser use tool: standard tool use pricing applies. The tokens it consumes fall into two groups, and they behave differently over a task.

The first group is paid for declaring the toolset. One `browser_toolset_20260801` entry in a Messages API request's `tools` array brings in the definitions of its member tools (individual actions such as `navigate`, `read_page` and `screenshot`) together with the tool use system prompt. With the default members, this comes to about 6,600 input tokens per request. Turning on all four optional members raises it by about 880 tokens, and disabling members through the entry's `configs` field lowers it.

The second group is whatever your executor, the code that runs Claude's calls in your browser, sends back in tool results. Accessibility trees, page text, and console or network entries add tokens as text. Screenshots and zoom images are billed as image input.

Which kind of content comes back depends partly on the page. Element references, handles such as `ref_3` that identify an element on the page, are best-effort. A virtualized list, a canvas-rendered interface or a page that re-renders on scroll might not expose stable ones. On those pages a supported model such as Claude Opus 5.5 falls back to screenshots and coordinate clicks, and each screenshot returned is image input on the bill.

The published overhead numbers are approximations, and returned content varies by task, so measure real requests. The token counting endpoint estimates a request before it is sent. After the call, `usage` in the response gives the exact count.